Payment, freight, packaging, liability and tooling ownership are the commercial terms that accompany a supplier RFQ (request for quote). They come from the standard the plant has configured. Adding them to the package is the fifth step, following the quality clause list, of the `supplier-quote-request` skill that ships in Anthropic's Claude for Manufacturing plugin.